The interactive in-class exercise option in Claude Academy's AI Fluency for Educators course begins with the educator describing classroom setup, typical class size, available time, interactions that work well, and learning goals. The educator and the AI then collaborate on an activity, think through logistics such as forming groups and sharing results, and anticipate different student responses. The educator develops clear instructions, timing and facilitation notes. The final check tests instructions for clarity, considers accessibility and different learning styles, and plans for contingencies.